# Choosing how to get progress updates from Claude Fable 5.2

Three techniques make Claude Fable 5.2 more talkative during long agentic turns. The right one depends on what you control and on whether a person is watching.

**You control the harness, and the platform has mid-conversation system messages.** Have the harness append a short turn-scoped reminder (beta) once the model has gone several tool-calling steps without readable output. On Anthropic's multi-turn coding tasks, this cut Claude Fable 5.2's longest silent stretch roughly in half at no noticeable token or time cost.

**A human is directly in the loop.** Ask in the system prompt for a one-line statement of intent before work begins, brief updates along the way, and a short closing recap that stands alone and covers findings, actions, and next steps. Claude Fable 5.2 then wrote a message ahead of its first tool call in every run of the coding tasks, while output tokens per task grew about 20 percent. Pair this text with the harness reminder to get more interactive updates.

**The harness can't add reminders, or the platform lacks mid-conversation system messages.** Put this sentence in the system prompt instead:

```text
Every few tool calls, give the user a one-line update on where things stand.
```

On workflow automation tasks, Anthropic found that it removed most long silences.

**Nobody needs frequent updates.** This is the kind of work for which Anthropic recommends Claude Fable 5.2, since it performs well on long-running asynchronous tasks. Even the reminder combined with the opening and recap text leaves runs of several tool calls between one update and the next.